The procedure called "approve again" is how a Linked billing customer leaves the deprecated `org:billing_attribution` scope. In this Claude Platform beta, it means repeating the approval that the customer went through at their first link. Three details matter: request `billing:attribution offline_access` this time, reuse the customer's existing user profile, and skip any unlink step. The app needs `billing:attribution` and **Offline access** turned on, plus a default workspace, before you start.